A differentiated English language arts lesson needs a way to gauge readiness, a task for students who finish early, wording that keeps tier assignments revisable, and notes on the errors typical of each tier. Anthropic's `k12-lesson-differentiation` skill, part of Claude for Teachers, names these four the formative check, the anchor activity, flexible-grouping language and per-level misconception / common error notes. All four are mandatory in every differentiated lesson under its ELA rule R5, Required pedagogical infrastructure.